`GET /v1/organizations/cost_report` is the Claude API endpoint named Get Cost Report. It reports what an organization has spent on the Claude API, in USD, with the costs aggregated into buckets of one day each. The endpoint is marked legacy and belongs to the legacy Usage and Cost API, so new integrations should call `GET /v1/organizations/analytics/cost` instead.

```bash
curl -G https://api.anthropic.com/v1/organizations/cost_report \
    -H 'anthropic-version: 2026-10-21' \
    -H "Authorization: Bearer $ANTHROPIC_API_KEY" \
    -d 'starting_at=2024-10-30T23:58:27.427722Z'
```